The notebooks in the Claude Skills Cookbook set the beta headers for Skills automatically, and the cookbook shows what happens behind the scenes. The Python `Anthropic` client receives a `default_headers` dictionary whose `anthropic-beta` key holds all three beta names in a single comma-separated string.

```python
from anthropic import Anthropic

client = Anthropic(
    api_key="your-api-key",
    default_headers={
        "anthropic-beta": "code-execution-2025-08-25,files-api-2025-04-14,skills-2025-10-02"
    }
)
```